**Decision guide: does the Moda plugin cover the format you need?**

Moda is a design plugin for Claude, offered in the Claude marketplace. The questions below match common deliverables to the output types that Moda says it can produce.

**Is the deliverable a slide deck?** Moda builds presentations, and they export natively to PowerPoint or Google Slides. A team that works in either of those programs has a matching export.

**Is it a document for a prospect or reader?** Sales one-pagers, ebooks, reports, and proposal PDFs are all named among the things that Claude can create through Moda.

**Will it be printed?** Moda covers flyers, posters, and event collateral, and describes them as print-ready.

**Is it for advertising or social media?** This category includes Meta ads, social posts, carousels, images, and banners.

**Does it need to move?** Animated posts, motion graphics, and video overlays are on Moda's list as well.

**Does it belong on the web?** With Moda, Claude can make websites and landing pages, which the user can then edit and publish.

Whichever question gets a yes, the starting procedure stays the same. The user connects Moda, adds their brand, and then asks Claude to create the design. A deck, a poster, and a landing page all follow that one sequence.